# Decision guide: use the listed session or retrieve it again?

The Claude Compliance API exposes a local session both through a list endpoint and through `GET /v1/compliance/apps/sessions/local/{local_session_id}`, which returns one session for the string ID in the path. A second request is worthwhile only in some cases.

**You hope for extra fields.** Stay with the list result. Retrieval returns the same session object, and `user.email_address` is resolved identically by both endpoints.

**You hold a single ID.** Use the retrieve endpoint, passing the ID as `local_session_id`.

**You need the exact time of last activity.** Retrieve the session or its messages. The `updated_at` field is the RFC 3339 UTC timestamp of the last retained inference call, never earlier than `created_at`. The list endpoint gives only a lower bound, which can briefly trail real activity when a session is still active at a page boundary or at the upper end of a `created_at` window. Retrieval reflects the exact latest retained call.

**The session has `truncated: true`.** Retrieval does not make the time exact. The flag, false by default, marks a session with more inference calls than the service's limit of 100,000 per session. Its `updated_at` is a lower bound and can differ between list and retrieve. The messages endpoint returns just the earliest calls, up to the limit, and ends before the session does.

**You suspect retention shifted the last-activity time.** It did not. Retention drops only the oldest calls, so `updated_at` is unaffected until the entire session has aged out. `created_at` is the field that changes when the session spans the child organization's retention boundary.